**Q: Surely anything I can toggle in Claude Tag's settings screens has an API equivalent? I want our Slack defaults under version control.**

Not everything does. The Claude Tag API, in beta for Claude Enterprise organizations, can change six Claude Tag settings. A setting outside those six has to be changed in claude.ai.

Your organization's Slack defaults are also outside the API's reach. They live on the **Slack** page in Claude Tag settings, and changing them is a claude.ai task. A version-controlled script can therefore apply the six settings that the API supports, using a key with the `write:claude_tag` scope, while the Slack defaults and any other setting remain something a person updates in claude.ai.